**Q: I came across something called guideline-generation while browsing Claude Cowork plugins. What is it, and who makes it?**

It is a skill inside Brand Voice, a partner-built plugin that Tribe AI made for Claude Cowork. The plugin lives in Anthropic's GitHub repository anthropics/knowledge-work-plugins, and the skill's file is `partner-built/brand-voice/skills/guideline-generation/SKILL.md`. Its job is to generate comprehensive, LLM-ready brand voice guidelines from source materials such as brand documents, sales call transcripts, discovery reports or direct user input. Those raw materials become structured, enforceable guidelines. The output also carries confidence scoring, which rates how well each part is supported, and open questions, which flag ambiguities that could not be resolved.